**Conquest MCP Server: which tools read plan info?**

The Conquest MCP Server, which connects Conquest's financial advice engine to Claude, includes these seven tools for retrieving information about a plan: `get_plan_data`, `get_plan_goals`, `get_plan_insights`, `get_plan_kpis`, `get_plan_portfolios`, `get_plan_projected_values` and `get_plan_strategies`. Each name points to what it retrieves, namely the plan's data, goals, insights, KPIs, portfolios, projected values and strategies. The seven are part of the 21 tools shown on the server's Claude marketplace listing.